# Questions and answers about federation rule data in the Anthropic Terraform provider

These answers concern the `anthropic_federation_rules` data source of the Anthropic Terraform provider (public beta), which lists federation rules, the rules that govern exchanging an issuer's JWT (JSON Web Token) for an access token.

**Why is `workspace_ids` empty on one of my rules?**
The field normally holds the tagged IDs of the workspaces where the rule is enabled. Older rules that carry only the legacy `workspace_id` binding may show it empty.

**Does a filled-in `workspace_ids` always apply?**
No. When `applies_to_all_workspaces` is true, the list is ignored at exchange time.

**How can I tell who last edited a rule?**
Read `updated_by_actor_id`, with the time in `updated_at`. Creation has the matching `created_by_actor_id` and `created_at`, and archiving has `archived_by_actor_id` and `archived_at`. The actor fields contain a tagged ID beginning with `user_` or `svac_`.

**Can `match.claims` test a claim that is not a string?**
It cannot. The map holds exact-match `{claim: value}` pairs against top-level claims, and only string-valued claims can be matched that way. Non-string claims are handled with `match.condition`.

**What may a `match.condition` contain?**
It is a CEL expression over the JWT's claims, meant for logic that the structural fields can't express. The result has to be a boolean, and `claims` is the only variable it may reference.

**Could a condition simply be `true`?**
No. A constant-true expression, of which `true` is an example, is rejected with 400.